**Prompt cache duration on Claude Fable 5.1: what pauses do to the bill**

The Claude API offers prompt caching in two durations, 5 minutes and 1 hour. The longer one costs more to write. At launch, Claude Fable 5.1 charged $20 per million tokens for a 1-hour write and $12.50 for a 5-minute write. Input was $10, output $50, and a cache read $0.25. The longer duration earns back its premium when pauses would otherwise let the short cache expire.

Anthropic's 20-issue triage job shows the crossover. Without pauses, a Claude Fable 5.1 session averaged $2.42 on the 5-minute cache and $3.09 on the 1-hour cache. With 10% of turns paused, the order flipped to $4.50 and $2.96. Pausing every turn for 6 minutes widened it to $22.89 and $3.01. The two settings broke even when 3.1% of turns were paused.

A third setting beat both on these three schedules. It keeps the 5-minute cache and sends a keep-alive request, a `max_tokens: 0` call on the same prefix, every 4 minutes. Its means were $2.29, $2.36 and $2.62 in the same order.

The explanation lies in the price ratios. Claude Fable 5.1 reads from the cache at 0.025x its input price, but its writes carry the standard multipliers. Re-reading a prefix costs little, which leaves the 1-hour write premium as the bigger expense. That ordering reversed with 45-minute pauses, where the keep-alive requests added up to more than the premium. The 0.025x ratio is stated here for Claude Fable 5.1, and cache read pricing varies from model to model.